When a job involving Fireflies meetings is a big one, Claude can pass the question or task to an assistant that carries out the work on its own. Using it requires leaving its permissions checked at the time of connecting, and its sessions can draw on the user's AI credits. That assistant is Fred, the Fireflies AI assistant, which is included with the Fireflies connector.